**Q: I'm new to our in-house team and I'm writing a stock reply for privacy questions with Anthropic's legal plugin. Is pointing people to our privacy notice all that the template needs?**

No, the privacy notice is only one of four elements. The legal-response skill (the `/legal-response` command in the Legal Productivity Plugin, in Anthropic's knowledge-work-plugins repository) says a privacy inquiry template should contain a reference to the organization's privacy notice, specific answers based on current practices, links to relevant privacy documentation, and contact information for the privacy team. A reply that only cites the notice would lack the specific answers, the documentation links and the privacy team's contact details. The skill also says that generated responses should be reviewed by qualified legal professionals before being sent.